**Briefing: access, data sources and data requests for Enrichley**

**The product.** Enrichley appears on the Claude marketplace as a plugin for finding, enriching and validating B2B (business-to-business) leads inside Claude. Its four features are Company Lookalike, People Search, Email Finder and Email Validation.

**Access.** Using the plugin requires an Enrichley account with an active subscription. Sign-in uses OAuth, which keeps the user's API key private.

**Where the data comes from.** Enrichley names two kinds of origin for its business contact data: third-party B2B data partners and public sources. The public sources include company websites, business registries and professional profiles. Email Finder, in Enrichley's description, derives likely work addresses from a person's name and a company domain and checks them.

**Legal basis.** Enrichley's statement here is conditional. Where Enrichley acts as controller, it says that processing relies on legitimate interests under GDPR Art. 6(1)(f). It also states that CCPA/CPRA sale or sharing opt-outs are available.

**Making a request.** Anyone can ask whether Enrichley holds their data, request deletion or opt out. There are two routes:

- the page at https://enrichley.com/data-removal
- email to privacy@enrichley.com

Enrichley gives further details in its privacy policy at https://enrichley.com/privacy-policy.